**Claude Code on Windows, no Git Bash. My `PreToolUse` script exits 1 to warn, and that now blocks the call. I want warnings to pass but crashes to block. Is `"onFailure": "continue"` the answer?**

Only if you want the call to go ahead whenever the hook fails. With `"continue"`, exit code 1 lets the call through whether the script was warning or crashing.

For your case, do this instead:

1. Add `"onFailure": "block"` to the hook.
2. Change the script to exit 0 where it warns, so those calls proceed.
3. Print the warning to stdout as the `systemMessage` field of one JSON object, which still shows it on `PreToolUse`:

```json
{"systemMessage": "Warning: this command touches many files"}
```

The `onFailure` field requires v2.1.295 or later.